`created_at` and `updated_at` are read-only String attributes on each item of the `anthropic_beta_organization_webhooks` data source in the Anthropic Terraform provider. `created_at` records when the webhook endpoint was created, and `updated_at` records when it was last changed. Both are written in RFC 3339 format. `created_at` is also the field that the data source's `order` argument sorts by.